**Q: I inherited a project on v1 of the MCP TypeScript SDK. As far as I can tell you create the server just by handing it a name and a version. Is that correct?**

Yes. In v1 of the MCP TypeScript SDK (`@modelcontextprotocol/sdk`), you construct the `McpServer` class with an object holding `name` and `version`. The Node/TypeScript guide in Anthropic's mcp-builder skill shows it this way:

```typescript
import { McpServer } from "@modelcontextprotocol/sdk/server/mcp.js";

const server = new McpServer({
  name: "service-mcp-server",
  version: "1.0.0"
});
```

The sample name follows the guide's `{service}-mcp-server` naming format, and its recommended layout places this initialization in `src/index.ts`. Tools are then added to the resulting `server` object with `server.registerTool()`. The guide applies to projects like yours that already depend on v1; new servers should follow the v2 guide.